A finance team at a bakery chain wants Claude to read reports from Google Cloud Storage, and their developer wants the setup in a Python script. He has the file `service-account-key.json` and the ID of the team's Claude Tag Bundle.

The Anthropic Python SDK adds a `gcp_service_account_key` credential through the Claude Tag API (beta, Claude Enterprise organizations only). The Bundle ID is the first argument, and keyword arguments follow:

```python
from pathlib import Path
import anthropic

client = anthropic.Anthropic()

credential = client.beta.organization.claude_tag.bundles.credentials.create(
    "capp_011CZkZjLP1cWxj5EtMmdgbq",
    display_name="Cloud Storage reports",
    allowed_hosts=["storage.googleapis.com"],
    auth={
        "type": "gcp_service_account_key",
        "key": Path("service-account-key.json").read_text(),
        "scope": "https://www.googleapis.com/auth/devstorage.read_only",
    },
)

print(credential.id)
```

He swaps in his own Bundle ID. The key file is sent as text, `allowed_hosts` names the Google API host that Claude calls, and `scope` sets the OAuth scope. The returned object's `credential.id` identifies the new credential for later updates or deletion.